**Can I tell whether an in-app survey went to everyone?**

*One of our admins ran a survey inside Claude. I want to know when it was launched and whether the whole org got it or just some teams.*

The `claude_survey_created` activity from `GET /v1/compliance/activities` in the Claude Compliance API covers this. It is recorded when an organization admin launches an in-app survey to the audience they chose, whether the survey opens right away or at a scheduled start time. Read the boolean `all_members`. A value of true means every member of the organization was included. A value of false means the survey went to members who belonged to any of the selected groups, departments or cost centers. That membership is evaluated at launch, and matching any one selection is enough.